**One builder call to swap when a Java gateway can't be changed**

Getting the Claude API key back into `X-Api-Key` takes a single substitution in Java. The need arises after moving to the Anthropic Java SDK for API version `2026-10-21`, where a key given through `apiKey` leaves as a bearer token that a gateway reading `X-Api-Key` won't see. The new call replaces `apiKey` on the `AnthropicOkHttpClient` builder rather than joining it, and it is `putHeader`:

```java
AnthropicClient client = AnthropicOkHttpClient.builder()
    .putHeader("X-Api-Key", apiKey)
    .build();
```